**Questions and answers: what a Cowork skill recording captures and keeps**

Recording a skill means demonstrating a task so that Claude can propose a custom skill from it. The feature is limited to Cowork in Claude for Mac on the Pro, Max, Ultra, and Team plans.

**Does the recording see only the task I'm demonstrating?**
No. Everything visible on your screen is captured for as long as the session lasts, and so is anything you say. Before you begin, close the files, apps, and conversations that you don't want included.

**What should I avoid during the session?**
Don't type passwords or secrets, and don't bring sensitive information or private conversations onto the screen.

**Can I abandon a recording?**
Yes. Clicking "Discard" throws it away without creating anything. Note that a recording runs for about 10 minutes, and when its final countdown hits zero, the captured material is sent to Claude just as if you had clicked "Done."

**Is the video stored?**
Claude reviews the recording to build the skill, but the video and the audio aren't retained. What remains afterward is a set of screenshots from the session.

**Where are those screenshots, and how do I remove them?**
Expand the Recorded demonstration step in the Cowork task to view them. They live in that task, and deleting the task deletes them with it.

**What happens to the skill that I save?**
It appears in your skills list and works as any other skill does. The same terms govern editing it, sharing it, and deleting it.